A backend developer at a language school is writing the server endpoint that lets students enter class meetings from the school's website. She needs to know which values go into the token her server hands to the browser.

For the Zoom Meeting SDK for Web, that token is a JWT signature, and it must come from a backend server so the SDK Secret never appears in frontend code. The `zoom-meeting-sdk-web` skill, in the partner-built Zoom plugin of Anthropic's knowledge-work-plugins repository, lists six things the signature encodes:

- `sdkKey`, or `clientId` for newer apps
- `meetingNumber`
- `role`, where 0 means participant and 1 means host
- `iat`, the issued-at timestamp
- `exp`, the expiration timestamp
- `tokenExp`, the token expiration

Her students join as participants, so the browser asks her endpoint for a signature with role 0:

```ts
body: JSON.stringify({ meetingNumber, role: 0 }),
```